A platform engineer dreads each model release because every product team at his company has to rewire its own code. He looks for a company that avoids this.

Magnific, the AI creative platform, routes model calls from every team through its own internal AI gateway, a single layer between the teams and the models. When Magnific made Claude Opus the default for enterprise users of its main agents in July 2026, the switch was a configuration change.

Francisco Castro, VP of Engineering at Magnific, described the effect on new work: "Claude sits behind our existing AI gateway, so a new integration takes days, not weeks." On rollouts he said, "Enabling a new Claude model for every team is now an infrastructure-as-code change." The gateway keeps every Magnific team on the latest Claude models.